**How to set up Anthropic's legal plugins and connectors**

Anthropic's legal industry release has two main building blocks. MCP connectors bring documents, communications, and records tied to specific matters into Claude, and practice-area plugins package the tasks lawyers run most often. The updates built on Claude Opus 4.7, which Anthropic described at release as its most capable publicly available model for legal reasoning and long-document work.

1. **Enable them.** The new connectors and plugins are open source and available in Claude Cowork. An enterprise admin can turn them on in workspace settings.
2. **Install a plugin.** Each one installs in Cowork or Claude Code with a click.
3. **Complete the setup interview.** All 12 plugins begin with a short interview about your playbook, escalation chain, risk calibration, and house style. Its purpose is to make Claude's answers specific to your team instead of generic.
4. **Add your own material.** Teams can layer on their precedents and playbooks to customize the skills, the reusable instructions that encode a team's standards.
5. **Check cookbook availability before planning programmatic use.** Only Commercial Legal, Corporate Legal, Litigation Legal, and Product Legal are also offered as cookbooks that can be deployed as Managed Agents in the Claude Platform.
6. **Look to the ecosystem for what is missing.** Anthropic notes that no single set of plugins can cover every practice, and it describes the plugin and skill ecosystem as open protocols. Box, Legal Quants, Lawve AI, and Thomson Reuters were among the early contributors that had already shipped skills, plugins, and style conventions. Community-maintained skills can be explored via Legal Quants and Lawvable, and any partner can submit connectors and skills through the Directory.